Before installing an analytics add-on for his team, an operations manager at a small software company asks two things: where it sits in the catalog, and whether anyone has confirmed who built it. He is looking at Google Analytics Skills – Automations.app, a plugin of 12 Google Analytics 4 (GA4) skills made by Automations.app.

Its Claude marketplace listing answers both questions. The plugin appears under three categories: Data, APIs and Databases. Its developer tier is Verified. That label has a specific meaning in the marketplace: Verified plugins come from developers whose identity Anthropic has verified. He can therefore tell his team that Anthropic confirmed the identity of this plugin's developer. If he wants more detail, the listing places a "Learn more" link beside the tier's explanation.